**Q: Terraform apply on my Anthropic workspace fails with "'inference_data_privacy' is not a valid field." What am I missing?**

The beta value `efs-2026-10-01` is missing. In the Anthropic Terraform provider, setting or reading `inference_data_privacy`, which `anthropic_beta_workspace` uses to attach external storage, requires `efs-2026-10-01` to be listed in `betas`. It can go on the resource, on the data source or in the provider block. Without it, the API refuses a write with exactly that message, and a read silently leaves the block out. If you add the value to the resource's `betas` later, that plan shows `inference_data_privacy` as known after apply, and the apply then reads it.